**The finding stage in a multi-stage Claude Sonnet 5 review harness**

The finding stage is the part of a code-review harness in which the model inspects code and lists issues. If the harness also has a separate verification, deduplication, or ranking stage, the prompt should explicitly tell Claude Sonnet 5 that its job at the finding stage is coverage rather than filtering. One sentence from the recommended prompt language does this:

```text
Your goal here is coverage: it is better to surface a finding that later gets filtered out than to silently drop a real bug.
```